**Q: A teammate's code passes `output_format` and mine passes `output_config.format`. He insists his is the real Claude API parameter. Who's right?**

You are, at the API level. For JSON outputs, the feature that holds Claude's response to a JSON schema, the canonical parameter of the Claude Messages API is `output_config.format`.

His code can still be valid. `output_format` is a convenience parameter that some SDK methods accept, `.parse()` being one example. Since only some methods take it, don't assume it carries over to every call. If you call `messages.create()` directly, write `output_config: {format: {...}}`, and keep `output_format` for the SDK methods that accept it.